# How to start an open source review with the `oss-review` skill

The `oss-review` skill is part of the ip-legal plugin in Anthropic's claude-for-legal repository. It checks open source license compliance, and its first steps run in a fixed order.

**1. Load the practice profile.** Before any dependency is scanned, the skill has Claude read `~/.claude/plugins/config/claude-for-legal/ip-legal/CLAUDE.md`. If that file is missing or still holds placeholders, Claude is to stop and run `/ip-legal:cold-start-interview`. The profile names who owns OSS review (often engineering with legal sign-off), how copyleft obligations are escalated, and which work-product header to prepend. An uploaded OSS policy, where one exists, is the source of truth for accepted, review-triggering and banned licenses.

**2. Settle the scope.** There are three paths:

- A dependency list (`package.json`, `requirements.txt`, `go.mod`, `Gemfile`, `Cargo.toml`, `pom.xml`, an SPDX or CycloneDX SBOM, or a lockfile): classify every entry and roll up the obligations.
- A single library: classify it and walk its transitive dependencies if they are available.
- The team's own code, about to be open-sourced: check direct and transitive embedded code, confirm that the chosen outbound license is compatible with all embedded licenses, and verify the LICENSE / NOTICE files.

**3. Establish the deployment model.** The skill calls this the single most important input after the license list, since one library carries different obligations depending on how the software is delivered. The choices are SaaS / hosted service, distributed binary, internal only, and embedded / firmware. The answer is flagged in the output memo.

**4. Read each license itself.** Metadata is not enough. A LICENSE file may say MIT while the headers say GPL, a README may claim Apache with no license file present, and package manager metadata can be stale.